The `/customer-research` skill from Anthropic's customer-support plugin sets out two ratings at the bottom of its four-level confidence scale. Low Confidence applies if the answer is inferred from related information, if the sources are outdated or potentially unreliable, or if they contradict one another; such an answer should be verified before it is shared with the customer. Unable to Determine applies if no source holds relevant information or the question needs specialized knowledge the sources lack, and Claude is then to recommend an expert or team to contact.